Taking on a new client or a new matter in Referent involves several steps: checking for conflicts, capturing the parties, recording scope and fee terms, opening the matter, and preparing an engagement letter for the lawyer's signature. A law firm using the Referent plugin from the Claude marketplace has a skill that runs this intake, named `matter-intake`.